Building a course or a coaching product in Kajabi, or adding an offer, is covered by tools that Claude gains from the Kajabi connector. Courses have `create_course`, coaching has both `create_coaching` and `create_coaching_session`, and offers have `create_offer`. A further product tool in the connector's list is `create_download`.